**Row validation in tres-import-contacts**

tres-import-contacts, a skill in the TRES Finance plugin for Claude Code, checks each row of the contacts file before importing. A row with a blank or missing Contact Name is skipped, since the user hasn't identified that address yet. A row with a blank or missing Contact Address is skipped too. Whitespace is trimmed from the name, address and tag values. When Contact Tag contains commas, it is split into separate tags, each tag is trimmed, and empty strings are removed.